In a chat with an AI, the time savings stop when the scientist leaves, because each step waits on their direction. Getting past that means delegating an entire workflow and knowing whether its output deserves trust. A tested skill that takes over part of the work and an agent that files a weekly report on the field are what learners have after "Learn to work agentically," part of Claude Academy's AI Fluency for Scientists (beta).